Claude Fable 5 spends more time thinking and consumes more of a user's usage limits, according to Anthropic's guidance on choosing a model in Claude Cowork. The company says that cost may be worth it on work that is time-consuming or costly to get wrong. It therefore recommends reserving Claude Fable 5 for one's most important work, especially jobs that use multiple tools and require a series of judgment calls.